**I'm new to the admin side. What permissions do I need on the Anthropic end before I can link our AWS account in the Verification Portal?**

You need a role that can link accounts, and which one depends on the kind of organization. In the Claude Console it is Admin. On a Claude Team or Claude Enterprise plan it is Owner or Primary Owner.

Holding the role in a single organization may not be enough. If other organizations are linked to yours in the Verification Portal, you need a qualifying role in every one of them. The requirement is the same whether the cloud account is an AWS account, a Google Cloud project, or an Azure subscription.